**Is restricting an AWS KMS key by workspace required for Anthropic CMEK?**

Deciding which Claude workspaces may use a customer-managed encryption key (CMEK) in AWS KMS is a choice, not a mandatory part of setup. A team that wants only certain workspaces on the key edits the key policy and adds a condition listing them by compartment ID, the value that identifies a workspace in the policy. That key policy condition is how the restriction gets made.